A QA tester notices that a finance chatbot remembers her earlier questions all afternoon, then loses track of them after a colleague restarts the server. Both behaviors are expected in the CopilotKit finance assistant quickstart from Anthropic's claude-quickstarts repository.

Each chat thread maps to one managed session, a server-side session of Claude Managed Agents, so the agent remembers the conversation and follow-ups work naturally. The server keeps that thread-to-session map in memory, though. Every restart or serverless cold start begins fresh sessions. The README calls this "Fine for a demo, not for production."

For a closer look during testing, the server logs a Console trace URL for each session. Opening it lets the tester watch the raw agent activity side by side with the chat.